Jamf's internal AI campaign, "Work on What Matters," accompanies the company's rollout of Claude Enterprise and uses a four-persona framework to meet employees at their readiness level. Anthropic's case study of Jamf, which manages and secures Apple devices, describes the message aimed at skeptics as deliberately low-stakes: "You don't have to overhaul anything. Just try automating one thing you'd rather not do."